The endpoint being called, not the topic of the request, settles the beta header in Claude Managed Agents. Creating or editing a memory store (beta documents kept between sessions) is a memory store call, which outside Amazon Bedrock takes `agent-memory-2026-07-22`. Connecting that store to a session is different, since the request goes to a session endpoint. It therefore carries the same header as other session calls, `managed-agents-2026-04-01`.